Picture end customers A and B, both served from one platform's Google Cloud project in the `us` region with Enterprise Frontier Safeguards (EFS, beta) on Claude Models on Google Cloud (Google managed). They share that region's bucket and encryption key, so a failure of either hits both of them while leaving alone anyone who doesn't use it. If their calls to any Claude model start being refused inside roughly an hour, and can keep being refused until the fault is fixed, the pattern matches an unavailable key.